**Our custom tool is quick, so my plan in Claude Managed Agents is to execute it right away and look at permissions just before replying. Any problem with that order?**

Yes, the order has to be reversed. Read the `evaluated_permission` on the `agent.custom_tool_use` event before doing anything else, since it decides what your client may do with the call.

With `ask`, the call needs a confirmation, and that confirmation comes before the tool runs. With `deny`, your client doesn't run the tool and doesn't send a result for it either. Executing first would break both rules: an `ask` would run unconfirmed, and a `deny` would run when it never should. If you use the Go SDK's session tool runner, stay on the latest SDK, because an older runner can run a denied call.